Approve Spend Limit Increase Request, the beta Claude API endpoint at `POST /v1/organizations/spend_limit_increase_requests/{spend_limit_increase_request_id}/approve`, can fail in two ways. It can return its own error code, `sandbox_egress_restricted`, with HTTP status 403 and the code placed in `error.details.error_code`. It can also return the general HTTP errors, which any method of the Claude API may produce regardless of its endpoint-specific codes.